**Q: Payroll accrual in the finance plugin's journal-entry skill: what's included, and which accounts?**

The `payroll` type in the journal-entry skill of Anthropic's finance plugin (anthropics/knowledge-work-plugins) has Claude calculate four kinds of accrual. These are salaries for days worked but not yet paid, benefits (health, retirement contributions and PTO), employer payroll taxes, and bonuses if applicable, based on plan terms. On the debit side are salary expense, benefits expense and payroll tax expense. On the credit side are accrued payroll, accrued benefits and accrued payroll taxes. The skill asks that qualified financial professionals review the entry before it is posted.